Knitters upload photos of dense stitch charts to a pattern app, and an agent converts them into row-by-row instructions. The developer moved it from Claude Sonnet 4.6 to Claude Sonnet 5, and the usage counter climbed even though the pattern text is unchanged.

The cause is a new tokenizer, the component that splits text into billable tokens. On Claude Sonnet 5 the same text takes about 30% more tokens than on Claude Sonnet 4.6, so token estimates and limits need recomputing. Claude Sonnet 5.5 uses that same tokenizer.

Claude Sonnet 5 suits this job in other respects. It has high-resolution vision (2576px) for small chart symbols and near-Opus quality on coding and agentic work. Its `effort` setting, which controls how hard it works, accepts `low`, `medium`, `high`, `xhigh` and `max`. It is an earlier Sonnet; Claude Sonnet 5.6 is the current one.